**Building the Google Cloud address for a telemetry destination update**

On Google Cloud (Anthropic managed), the address for editing an OpenTelemetry destination has two halves. The front half identifies the Google Cloud project and the `global` location on `claude.googleapis.com`. The back half is the same path used on the direct Claude API, `/v1/organizations/telemetry_destinations/` plus the destination ID. Joining them is the segment `claudeOrganization/invoke`.

```
https://claude.googleapis.com/v1/projects/$ANTHROPIC_GOOGLE_CLOUD_PROJECT/locations/global/claudeOrganization/invoke/v1/organizations/telemetry_destinations/$DESTINATION_ID
```

The result reaches the Update a Telemetry Destination endpoint.